`read:ip_allowlist` is the Claude Enterprise scope to give tools that only read the IP allowlist through the Admin API (beta), since it permits reading the list but not replacing it. Narrow scopes are one of several ways to limit who holds a key. Keep keys in a secrets manager and delete each one when you stop using it, including Console Admin API keys created before you began using this API. Claude Console organizations can also store fewer keys: where an automated job's platform has an identity provider, the job can use a short-lived token, set up through WIF.